A graduate student on a shared Linux workstation installed bubblewrap and socat through conda and put them on her PATH, yet the research app on that machine never picked them up. She has no `sudo` rights.

The app is the Claude Science desktop app. It has closed (standalone access ended December 16, 2026, or January 8, 2027 for Enterprise), and Claude Science is now in Claude. On Linux, the app's sandbox needs bubblewrap 0.8.0 or later and socat. It runs them from system folders such as `/usr/bin` and `/usr/local/bin` and doesn't search the PATH, so her PATH change has no effect.

Installing the two tools for the whole system takes root or `sudo` access. Without that access, she can ask her system administrator to install them, or she can approve a copy of her own, such as the one from conda.